**Choosing the audience of Claude's identity token**

The audience that Claude Tag puts in the identity token it sends to your authorization server is one of two values, and the **Audience** row on the dialog's card tells you which. Normally it is the server's own `iss` value, an HTTPS URL sharing a host with the token endpoint, for example `https://auth.example.com`. If the server demands the token endpoint URL as audience, it is the full `https://` address from **Token endpoint**. You make the choice under **Authorization servers** > **Connect an authorization server** by filling in or emptying **Issuer URL**.